Despite its name, `linked_organization_spend_limit_reached` isn't only about limits. In Linked billing (beta), the Claude API returns it for a customer-billed request when no credit on the customer's account can pay. It also returns it when the customer's spend through your app reaches their cap, and when their organization reaches its own monthly spend limit. A separate code, `user_profile_not_billable`, can signal that the organization can't be billed, for example because it has no billing set up.